Letting a small group try the merged chat and Cowork experience while a security review is still running is an option in Claude Enterprise, provided the security team can accept the risk. Roles do the separating. Non-pilot members, other than Owners and Admins, go into a custom role with their existing access and without the new experience. Anyone later taken out of the pilot can read their moved chats but only as read-only. The access in question is "Chat and Cowork unified", assigned to the pilot role and afterward enabled in Organization settings > Capabilities.